`FileID` is the property of `FileDocumentSource` that receives the `ID` of a Claude Files API upload in the Anthropic C# SDK (12.41.0 or later, no beta header). The `FileDocumentSource` becomes the `Source` of a `DocumentBlockParam`. That block goes into the `List<ContentBlockParam>` of a `UserMessageParam`, and a `TextBlockParam` holding the prompt follows it. Below, `meta` is the `FileMetadata` that `client.Files.Upload` returned.

```csharp
var userTurn = new UserMessageParam
{
    Content = new List<ContentBlockParam>
    {
        new DocumentBlockParam { Source = new FileDocumentSource { FileID = meta.ID } },
        new TextBlockParam { Text = "Summarize this document." },
    },
};
```